After a rollout, two developers at a media company report odd results. Nadia's requests from the terminal aren't reaching the company gateway, and Sam's new laptop won't start Claude Code at all.

Both symptoms match a **Helper script** that fails Claude Code's checks. This script, set on the **Connection** page of the Enterprise Admin Console, can be run by Claude Code in the terminal when the organization manages it from that console. If it fails the checks, Claude Code doesn't use the organization's gateway or base URL. It falls back to the provider and credentials set on the computer, as with Nadia, or doesn't start when no provider is set, as with Sam. With a cloud provider and no base URL, the developer needs their own credentials.

Running `/status` in Claude Code shows why the script didn't run.